**I've got an `org:admin` OAuth token. That means I can disable any federation rule in my organization for a workspace, right?**

Not necessarily. On the Claude API's Remove Federation Rule Workspace endpoint (`DELETE /v1/organizations/federation_rules/{federation_rule_id}/workspaces/{workspace_id}`), the rule's own `oauth_scope` value also matters. With an OAuth token, you can manage workload identity federation rules whose `oauth_scope` is one of these:

- `workspace:developer`
- `workspace:inference`

If the rule has any other scope, you may need a Console session to manage it. Keep the two scopes apart: `org:admin` is what your token must carry to call the endpoint at all, while `oauth_scope` belongs to the rule you are disabling.